This JSON points the Claude for M365 add-ins for Excel, PowerPoint, Word, and Outlook at an OpenTelemetry collector and supplies its authentication header:

```json
{
  "otlp_endpoint": "https://otel-collector.example.com",
  "otlp_headers": "Authorization=Bearer <token>"
}
```

The first key holds the collector's base URL and the second holds an `Authorization` header. In a direct-provider deployment on Amazon Bedrock, Google Cloud Vertex AI, Microsoft Foundry, or a gateway, these keys go in the body returned by your bootstrap endpoint.